How often do you want to revisit egress rules for the tunnel client of an MCP tunnel in Claude Enterprise? If an edit after advance notice from Anthropic is acceptable, allow the current pair by name: `elm.relay.anthropic.com` and `maple.relay.anthropic.com`. If you prefer a rule that keeps working when another hostname joins them, use the single wildcard entry `*.relay.anthropic.com`, which stands in for both names.